**Q: My notes on MCP tunnels for Claude Enterprise say the proxy image is `mcp-proxy`. I'm verifying a new release and only see other names. Did the proxy get dropped?**

No, the proxy is still there under a different image name. Your notes describe the research preview: its Helm chart 2 used a proxy image named `mcp-proxy`. The current MCP tunnel release calls its proxy image `tunnel-gateway`.

So when you verify a current release, `tunnel-gateway` is the image to look for. Anthropic's release workflow signs it, along with the Helm chart and the `tunnel-client` image. Helm, Argo CD and Docker don't check those signatures for you, so check them before each install or upgrade. Take the chart version and digests from the MCP tunnel releases page instead of the registry, because older signed releases also pass the signature check.